While building a study-flashcard generator, a developer lets Claude Code run terminal commands for him. Every so often, after a break, he is asked to sign in again even though he logged in earlier.

The cause lies in how the Anthropic CLI (`ant`) meets Claude Code's Bash sandbox. `ant auth login` stores a short-lived OAuth token that gets renewed. With the sandbox on, a sandboxed `ant` call can't save the renewed token, and the user may then have to sign in again.

`ant auth status` shows an `expires` time. Once that time has passed, he types this in Claude Code before any sandboxed `ant` call runs:

```
! ant models list
```

The leading `!` runs the command outside the sandbox, where the restriction on saving the token does not apply. The step matters only when the Bash sandbox is on.